When a merge alters a commerce agent, one of its skills, a tool description, or a fixture, the eval suite has to check the agent's behavior again. The check repeats every case across several trials, and a pass threshold defined for the set determines the result. In the run pattern of the commerce-evals skill, from the commerce-builder plugin in anthropics/commerce-agents, the cases run on this occasion are called the regression set.